A design-systems lead lists thirty plugins in her Claude Code `marketplace.json` and is tired of typing `./plugins/` in front of each. She would like entries to carry just the folder name.

Setting `metadata.pluginRoot` allows that. It names the directory under which a bare name resolves, a bare name being a single directory name with no `/`. With `"pluginRoot": "./plugins"` in `metadata`, this entry resolves to `./plugins/formatter`:

```json
{ "name": "formatter", "source": "formatter" }
```

Three limits apply. The value of `metadata.pluginRoot` must itself be a relative path inside the marketplace. It has no effect on a source that already begins with `./`. A source containing a `/`, such as `team-a/formatter`, is not a bare name, so her per-team nested folders still need the `./` prefix.